**Q: What is the PlanetScale plugin in the Claude marketplace, in a nutshell?**

It is a plugin that provides an authenticated, hosted MCP server linking Claude directly to your PlanetScale resources. MCP is the connection type the plugin uses to give Claude access to an outside service, and here that service is PlanetScale. Once connected, Claude can reach your PlanetScale organizations, your databases, their branches, their schema, and PlanetScale Insights data. The server is hosted, and access to it is authenticated.